**Fully qualified names of the spend-limit error classes**

`com.anthropic.models.EnforcedSpendLimitReachedException` (Java), `Anthropic\EnforcedSpendLimitReachedException` (PHP) and `Anthropic::EnforcedSpendLimitReachedError` (Ruby) each represent one Claude API error code, `enforced_spend_limit_reached`. The Messages API adds that code to a 429 when the monthly spend cap is reached. These classes are not in the usual locations: `com.anthropic.errors`, `Anthropic\Core\Exceptions` and `Anthropic::Errors`. Each is a subclass of the 429 class (`RateLimitException` in Java and PHP, `RateLimitError` in Ruby), so its handler must come first.

```php
try {
    // Messages API call
} catch (\Anthropic\EnforcedSpendLimitReachedException $e) {
    // spend cap
} catch (\Anthropic\Core\Exceptions\RateLimitException $e) {
    // other 429
}
```